Out of shell habit, Dmitri ends his policy script with `exit 1` whenever Claude Code tries to install an unapproved package. The script detects the install and complains, and the package gets installed regardless.

Claude Code treats a hook that exits with code 1 and prints no valid JSON output as a non-blocking error, so the action proceeds. The exception is a hook whose failure blocks the action, such as one with `onFailure` set to `"block"`. For enforcing a rule, the code to use is 2, which stops the action on events that can block, including `PreToolUse`.

```bash
echo "Blocked: package is not on the approved list" >&2
exit 2
```

Dmitri only has to change that one number. His stderr message then becomes the reason for the block.